In async tools, the Claude Messages API does less than a job scheduler would. It holds no connection open while a slow tool call is pending, it measures no timeout, and it gives no report of which calls are running. The conversation is its only record of a call's state. Everything else falls to your application: executing the work, tracking the calls that are still running, doing the waiting, and sending each result once it is ready. The feature is offered on select models, including Claude Opus 5.5.